**From an image block or `X=…,Y=…` back to the type that produced it**

A tool result holding a single image block, in a run that uses the Claude SDK computer toolset (beta, Python and TypeScript), came from either `screenshot` or `zoom`, and the driver returned a `BetaScreenshotResult` for it. A result shaped like `X={x},Y={y}` came from `cursor_position`, whose return value is a `BetaComputerCursorPositionResult`. The TypeScript method below produces the image case, with `this.display` standing for your own desktop wrapper.

```typescript
protected override async screenshot(
  ctx: BetaToolsetCallContext,
  input: BetaComputerScreenshotInput
): Promise<BetaScreenshotResult> {
  return { data: await this.display.pngBase64(), mediaType: "image/png" };
}
```